**HTTP 409 when renaming a federation issuer**

Renaming a federation issuer (an external OIDC identity provider trusted by a Claude API organization) fails with HTTP 409 if the new identifier duplicates one already used in that organization. A valid identifier is a slug such as `github-actions`: at least 1 and at most 255 characters, drawn from lowercase letters, digits and hyphens. The rename is made by sending the `name` body parameter to Update Federation Issuer, the beta endpoint at `POST /v1/organizations/federation_issuers/{federation_issuer_id}`.